To learn what a gene is associated with across 170+ functional genomics resources at once, a Claude Science user relies on the `harmonizome-database` skill, whose source is Harmonizome. For raw sequence data fetched by accession (FASTQ reads, assemblies, sample metadata), the source is the European Nucleotide Archive and the skill is `ena-database`. Anthropic ships both as pre-built Python skills that give Claude database access when they are enabled.